An Owner who looks for **Revoke** after a leak on a Claude Enterprise research preview MCP tunnel won't find it for one credential. For that credential, rotation takes the place of revocation, and the Owner or Primary Owner pairs it with a message to the Anthropic account team. The credential handled this way is the tunnel's **Beta token**, and possible exposure is enough to call for both actions.